**GetCredential and UpdateCredential on a single secret**

GetCredential returns a credential's metadata, and UpdateCredential updates the credential. Both belong to Claude Managed Agents (beta), where a credential is an individual secret stored inside a vault that Anthropic manages for the developer. They need two IDs and share one path:

```
GET  /v1/vaults/{vault_id}/credentials/{credential_id}    GetCredential
POST /v1/vaults/{vault_id}/credentials/{credential_id}    UpdateCredential
```